A QA engineer named Tomás is drafting test cases for a research assistant written in TypeScript with the Claude Agent SDK. The app shows answers word by word, and his checklist has only one failure case: the network goes down in the middle of an answer.

The app uses partial message streaming (`includePartialMessages: true`), which delivers raw API events as Claude generates them. A dropped connection is only one way such a stream gets cut off mid-message. The causes also include an interrupted turn and a fallback to a non-streaming request, so his plan should cover all three.

The expected events differ. `message_delta` arrives on an interruption but can be missing after a dropped connection or a fallback. With Claude Code v2.1.290 or later, bundled in the TypeScript Agent SDK from v0.3.290, `message_stop` still arrives before the turn ends in each case.